Splitting Claude API traffic between US-only and global inference doesn't add rate limit capacity, since all geos draw on shared limits. The choice of inference location stops at two values, `"us"` and `"global"`. For storage at rest and endpoint processing, known as workspace geo, the one available value is `"us"`. These constraints are the current limitations of Claude's data residency feature.